A technical artist at a textile company pipes fabric swatch footage into Zoom meetings with buyers, using a small Windows tool that acts as a camera. The footage arrives, but the shades look nothing like the cloth, and a buyer asks which color is real.

The Zoom plugin's send-raw-data guide, found in the anthropics/knowledge-work-plugins repository, attributes wrong colors in video sent through the Zoom Meeting SDK for Windows to a format mismatch: the program is sending BGR data (blue, green and red channels) instead of YUV. Its fix is to convert the frames to YUV420, also named I420. With OpenCV, the guide's playback loop does so for every frame it reads:

```cpp
cv::Mat yuv;
cv::cvtColor(frame, yuv, cv::COLOR_BGR2YUV_I420);
char* buffer = (char*)yuv.data;
```

The buffer prepared for sending points at the converted `yuv` data, not at the original `frame`.